A travel agency is retiring a Python script that reports on its Claude add-ons and folding the report into a PHP intranet. The developer copies the field names across, and the columns for lock state, scan result and last change stop working.

The Claude Enterprise Plugins API returns these fields in snake case, but four SDKs spell them differently:

| API field | Java, PHP | C#, Go |
| --- | --- | --- |
| `served_version_pinned` | `servedVersionPinned` | `ServedVersionPinned` |
| `content_scan` | `contentScan` | `ContentScan` |
| `updated_at` | `updatedAt` | `UpdatedAt` |

The PHP port therefore reads `servedVersionPinned`, `contentScan` and `updatedAt`. One caution applies under any spelling: while a version waits for its content scan, the plugin's `contentScan` does not describe that version and the plugin's `updatedAt` might not have changed, so the report should read the version itself.